**Q: Our Linux box has several people logged in. Could a colleague talk to my mcpdo daemon and use my open MCP connections?**

A colleague with an ordinary non-root account cannot reach it. On Unix systems, MCP Inspector v2 creates the directory for `mcpdod` (the background daemon that holds mcpdo's connections) with mode `0700`, or tightens an existing directory to that mode. The directory is owned by you, and it has to be a real directory, not a symlink. Inside it, the socket and the lock file both have mode `0600`.

Those permissions have two limits. Root can still reach the socket, and so can any process running under your own user account. A colleague with root access on that machine is therefore not kept out.